**Writing the sample Claude Desktop policy on Windows computers**

On Windows computers where members of a HIPAA-ready Claude Enterprise organization use Cowork (local mode), the sample Claude Desktop policy arrives as registry values deployed with a device management tool. Even `false` and `[]` are quoted as strings, and the administrator swaps the row of `x` characters for the organization's ID:

```reg
Windows Registry Editor Version 5.00

[HKEY_LOCAL_MACHINE\SOFTWARE\Policies\Claude]
"forceLoginOrgUUID"="xxxxxxxx-xxxx-xxxx-xxxx-xxxxxxxxxxxx"
"isLocalDevMcpEnabled"="false"
"isDesktopExtensionEnabled"="false"
"otlpContentCapture"="[]"
```

In short form, the registry path that holds all four values is `HKLM\SOFTWARE\Policies\Claude`.